A museum's digital team retired the container of memories used by last season's exhibit-guide agent. Now a curator asks whether the old notes can still be looked up, and whether next season's agent could use the same container.

For a memory store managed as `anthropic_beta_memory_store` in the Anthropic Terraform provider, archiving blocks three things. The archived store can't be attached to new sessions, its memories can't be created or updated, and the store itself can't be updated. Next season's sessions therefore can't attach it, and archiving can't be undone.

Four actions remain available. The team can read the store's memories, delete them, redact their versions, and delete the store. The curator's lookup is still possible, but adding a correction to an old memory is not.